`download_all_files()` is the helper at the center of the Skills Cookbook's file download test, as described in skills/CLAUDE.md in anthropics/claude-cookbooks. The test begins by running the notebook cell that generates the file and checking the response for a `file_id`. The helper is used next, after which the tester verifies that the file is in the `outputs/` directory and opens it in its native app to validate it. The helper is imported from `file_utils`:

```python
from file_utils import extract_file_ids, download_all_files
```